A new user of a plugin often has two problems: not knowing what to do first (the cold-start problem) and not knowing what the plugin can do (the value-prop problem). A single offer is meant to solve both in the ai-governance-legal plugin from anthropics/claude-for-legal. After writing the team's practice profile, Claude is instructed to ask "Want to see what I can help with?" and follow with a specific list of capabilities. The instruction comes from the plugin's cold-start-interview skill, which drops the offer when a concrete first task was already named in the interview.